**Does the Inference hooks timeout measure only my server's processing time, and is there one value for everything?**

No on both counts. Inference hooks for Claude Enterprise have two timeouts, and each accepts 1 to 10,000ms:

- **Prompt verdict timeout (ms)** defaults to 5,000ms.
- **File verdict timeout (ms)**, used by file checks (beta), defaults to 10,000ms.

Each budget spans the entire exchange with your AI security server, not just its thinking time. For files, that includes sending the frame. A verdict that arrives after the limit is treated as if the server were unreachable, so your **Failure handling** choice decides what happens next. For the prompt timeout, pick the lowest value that your server can reliably meet.